During testing of a houseplant-watering reminder bot, a developer sees no caching on the first few turns and suspects a bug. The bot has one small tool, a two-sentence system prompt and users who type things like "fern looks droopy". Its conversations run on a message thread (a Messages API beta, header `message-threads-2026-08-12`), where the server holds the history and each later request sends only new messages. A top-level `cache_control` goes out with every request, as it should.

The setup is correct. On a message thread, nothing is cached until the full conversation, together with `system` and `tools`, reaches the minimum cacheable length. What counts is that combined total, not the size of the small continue request just sent. Leave the top-level `cache_control` on every request, because it is a fixed field of the thread. Caching can start once the accumulated conversation is long enough.